Board minutes from a housing association run longer than the drafting tool allowed for. The developer would like the follow-up request to have a bigger output allowance and a different service tier, and fears that any edit will invalidate the continuation.

Resumable Messages (beta, header `resumption-2026-10-08`) permits both edits. A resuming request, the one that sends the resumption token along with the appended blocks, may set new values for `max_tokens` and `service_tier`. The same holds for `stream`, `thread` and `server_timeout_minutes`. If the tool reaches the association's systems through `mcp_servers`, the authorization tokens there can be replaced as well.

`cache_control` is changeable with one exception: on a thread continue request, the top-level `cache_control` value has to stay as it was. Fields outside the changeable set generally must match the earlier request.